The learning-output-style plugin states its philosophy in its README: "Learning by doing is more effective than passive observation." The README says that this Anthropic plugin transforms the user's interaction with Claude from "watch and learn" to "build and understand." The intended result, by its account, is that users develop practical skills through hands-on coding of meaningful logic.